# Troubleshooting: was it a crash or a hang in Office during a Claude for M365 session?

**Symptom.** A user on Windows says that Office "died" while Claude for M365 was working, and it is unclear whether the app closed (a crash) or stopped responding (a hang).

**Before you look.** Ask when it happened, in which Office app, and whether the app closed or froze. Without the time, you cannot match log entries to the incident.

**Diagnosis.** Event Viewer is the Windows record that tells the two cases apart. Open it, select Windows Logs, then Application. Near the reported time, look for events from the executable of the affected app:

| App | Executable |
| - | - |
| Excel | `EXCEL.EXE` |
| PowerPoint | `POWERPNT.EXE` |
| Word | `WINWORD.EXE` |
| Outlook | `OUTLOOK.EXE` |

Read the event number:

- **1000** records a crash, and the event names the faulting module.
- **1002** records a hang. That reading comes from a Microsoft Q&A community answer, since Microsoft has no official page that names event 1002.

**Next record.** Windows Error Reporting stores one report per crash or hang, in one of two folders. Check both if the first has nothing for the incident.

Signed-in user:

```text
%LOCALAPPDATA%\Microsoft\Windows\WER\ReportArchive
```

Whole machine:

```text
C:\ProgramData\Microsoft\Windows\WER\ReportArchive
```

**Scope.** Event Viewer and Windows Error Reporting are available on Windows only.